# A Claude apps gateway start-up warning about an unforwarded guardrail

An operator may find a guardrail warning in the Claude apps gateway's start-up log. It means two things hold together: managed settings name an Amazon Bedrock guardrail in a header, which the gateway doesn't pass along, and none of the gateway's `bedrock` upstreams sets `guardrail`. This log warning was introduced in the Claude Code 2.1.319 release on November 6, 2026.